`organization_id` is `null` on Compliance API Activity Feed entries that belong to a member's account and not to any single organization. Recording of these account-level activities, such as `trusted_device_revoked`, is restricted to members whose email address is on a domain that the parent organization has verified. The restriction was looser until about 17:00 UTC on November 13, 2026, when the feed could also record them for members on other domains. Entries captured under the earlier behavior remain in the feed.